**`config.to_dict()` for inspecting web tool settings (Python)**

`to_dict()` converts a tool config object from the Python SDK into a dictionary that `json.dumps` can serialize. For a Claude Managed Agents agent (beta header `managed-agents-2026-04-01`) returned by `client.beta.agents.create`, loop over `agent.tools`, pick the tool whose `type` is `agent_toolset_20260401`, and convert every item in its `configs`. The output is indented JSON that includes the `web_search` and `web_fetch` configuration.

```python
for tool in agent.tools:
    if tool.type == "agent_toolset_20260401":
        print(json.dumps([config.to_dict() for config in tool.configs], indent=2))
```